A stalled rollout, on a Helm install of a Claude Enterprise MCP tunnel, is a rollout that doesn't finish. Correct it immediately. The old pods keep serving during the stall, but only until they restart, so a tunnel that still works is no reason to wait. To find the fix, read the status of one of the new pods and match it to its remedy.